Because AI regulation changes quickly, the setup interview for Anthropic's AI governance counsel plugin has Claude verify that what it finds is current. The prescribed order is to ask, then research. The user names the regimes they believe apply, and Claude looks up the AI-specific rules, both in force and pending, wherever the company does business, deploys AI, or has affected parties. No regulation is to be presumed applicable at the outset. These directions appear in the cold-start-interview skill of ai-governance-legal, part of the claude-for-legal repository.